An operations analyst at a shipping insurer is designing a dashboard with one row per region. She wants to know whether a single indicator per row is enough to show how a user profile's key and bucket setup is going for Claude on Google Cloud's Agent Platform.

It takes two indicators. In the beta Claude API's Google-managed data controls, each region has its own status for the `cmek` (customer-managed encryption key) control, `BetaGoogleManagedCMEKRegionStatus`, and its own status for the `storage` (customer-owned storage) control, `BetaGoogleManagedStorageRegionStatus`. Both are discriminated by `type`.

Each status has five variants. For `cmek` they include `BetaGoogleManagedCMEKRegionNotConfigured`, `BetaGoogleManagedCMEKRegionPending` and `BetaGoogleManagedCMEKRegionActive`. For `storage` they include `BetaGoogleManagedStorageRegionNotConfigured`, `BetaGoogleManagedStorageRegionPending` and `BetaGoogleManagedStorageRegionActive`. Her dashboard has to handle all five variants, not only these three.